**Q: Quickest way to find slow API calls in my telemetry with Firetiger in Claude Code?**

Use the Firetiger plugin's query command:

```
/firetiger:query
```

It queries your telemetry with SQL and covers three kinds of data: traces, logs and metrics. The example request in the plugin's marketplace listing matches your case closely: "show me the slowest API calls in the last hour." Because the plugin connects Claude Code to Firetiger's MCP-powered platform, you can run such queries without leaving your editor.